The per-region `status` of an enabled `cmek` control, part of the Claude API's beta Google-managed data controls for Claude on Google Cloud's Agent Platform, tells where a region stands with its customer-managed encryption key. Its `type` has five values. `not_configured` means no key is set. `pending` means the region is validating the configured key, or the key has passed and the region has not started to apply it. `active` means the key passed validation and the region applies it. The remaining two are `failed` and `suspended`.